`cmek_preserve` events, which Access Transparency on Claude Platform uses for CMEK content preservation, received expanded documentation on July 10, 2026. The additions were a filter example, an example event payload, and two preservation reason codes, `policy_violation_investigation` and `csae_report`. The update also clarified that a preservation event is written regardless of whether a human reviewer or an automated safety pipeline initiated the preservation.